**Q: What do I pip install for the LlamaIndex multi-document agents notebook in the Claude Cookbook? Just `llama-index`?**

You need three packages. The Claude Cookbook recipe "Multi-document agents" (published March 2, 2024), a Python notebook that builds one agent per document for retrieval-augmented generation, begins with these commands:

```python
%pip install llama-index
%pip install llama-index-llms-anthropic
%pip install llama-index-embeddings-huggingface
```

Alongside LlamaIndex itself, the recipe installs an Anthropic LLM package and a Hugging Face embeddings package. That matches its setup, where Claude Opus 5.5 is the language model, imported with `from llama_index.llms.anthropic import Anthropic`, and the embedding model is imported with `from llama_index.embeddings.huggingface import HuggingFaceEmbedding`.